**Leadership of the MCP Security Interest Group**

The Security Interest Group of the Model Context Protocol (MCP) community has two facilitators, each serving the initial term. They are Den Delimarsky, whose GitHub handle is @localden, and Paul Carleton, whose GitHub handle is @pcarleton. Both facilitators are from Anthropic.